# Self-test: Claude Code features that are easy to confuse

Claude Code is Anthropic's agentic coding tool. Read each scenario, name the feature, and then check the answer.

**1. Learnings from last week's sessions were saved, and nobody on the project wrote them down.**
That is auto memory, which Claude builds as it works and which saves learnings across sessions. `CLAUDE.md` is different: it is a markdown file that you add to the project root, and Claude Code reads it at the start of every session.

**2. One large task has separable parts, and the results must be combined.**
Spawn multiple Claude Code agents. They work on different parts simultaneously under a lead agent, which coordinates, hands out subtasks, and merges what comes back.

**3. A developer wants several full sessions running at once, all visible on one screen.**
Background agents do this. The unit here is a full session, whereas scenario 2 divides one task into subtasks.

**4. A team wants to decide how its agent is orchestrated, which tools it can reach, and what permissions it has.**
The Agent SDK is the choice for fully custom workflows. You build your own agents on Claude Code's tools and capabilities and keep full control over those three things.

**5. A dependency audit has to happen every week.**
Run Claude Code on a schedule. Weekly audits, morning PR reviews, overnight CI failure analysis, and doc syncs after PRs merge are all repeating work it can automate. The three options are cloud scheduled tasks, which run in the cloud; Desktop scheduled tasks, which run on your machine; and `/loop`, which repeats a prompt within a CLI session for quick polling.